# What a Claude Managed Agents session accepts once it reaches its budget

In Claude Managed Agents (beta, header `managed-agents-2026-04-01`), a session budget is a hard spending ceiling chosen when the session is created. The platform compares it with the session's list cost, which is everything the session has consumed, priced at public list rates. When list cost reaches the cap, the session goes idle with a `stop_reason` of `budget_reached` instead of terminating.

A session at or over its budget sorts incoming events by one test: does the event settle work that is already in progress, or would it begin something new? Four event types pass:

- `user.tool_confirmation`
- `user.tool_result`
- `user.custom_tool_result`
- `user.interrupt`

Events that would start fresh work are refused. A `user.message`, for instance, gets a 400 error, and the error names the list of permitted events.

Acceptance is not the same as progress. A tool result delivered at the cap is recorded, but it triggers no model request, and the session remains paused at its budget. An application can therefore answer an outstanding tool call without restarting the model.

The interrupt is a special case. When every thread is paused at the cap, `user.interrupt` is accepted, yet it never shows up in the event list and has no thread to stop, since all of them have already halted. It can still have an effect: if the session has open workflow runs, the interrupt can pause them, just as it can at any other moment.

None of the four events lifts the pause. That takes a session update that changes or removes the budget. Once the update is accepted, the work that the budget paused picks up automatically, and the client has nothing further to send for it.